Two user choices shape a commit, the Tres Finance job that collects on-chain data: what to collect and which wallets to include. Full data collection maps to `false` and balances only maps to `true` in the variable `balancesOnly`. Choosing every wallet in the org maps to `null`, while picking specific wallets maps to an array of their IDs, in the variable `internalAccountIds`. A full collection across all wallets can therefore run as follows, with the wallet variable omitted:

```
triggerCommit(balancesOnly: false)
```

Both variables belong to the `triggerCommit` GraphQL mutation, as used by the TRES Finance plugin's `tres-data-collection-commit` skill for Claude Code.